**My Ruby app splits its Claude system prompt into two blocks, short instructions and then a big product manual. Which one gets the cache marker?**

The last one. With the Anthropic Ruby SDK, prompt caching for a system prompt is switched on by putting `cache_control: { type: "ephemeral" }` on the final block of the `system_:` array. In your layout that is the manual:

```ruby
message = client.messages.create(
  model: :"claude-opus-5-6",
  max_tokens: 16000,
  system_: [
    { type: "text", text: instructions },
    { type: "text", text: product_manual, cache_control: { type: "ephemeral" } }
  ],
  messages: [{ role: "user", content: "Summarize the key points" }]
)
```

A system prompt made of a single block follows the same rule, since its only block is also its last. Watch the spelling of the parameter: it is `system_:`, with a trailing underscore.